`DEFAULT_MAX_FILE_BYTES` in `anthropic.lib.tools.agent_toolset` is what the `anthropic` Python SDK 1.x calls the name that 0.x exposed as `READ_MAX_BYTES`. The module path is unchanged and the change is a pure rename. The earlier spelling is gone from 1.x, so imports of it and references to it break until they are updated.

```python
# 0.x
from anthropic.lib.tools.agent_toolset import READ_MAX_BYTES

# 1.x
from anthropic.lib.tools.agent_toolset import DEFAULT_MAX_FILE_BYTES
```